When Claude in Chrome first operates on certain news publisher sites during a Cowork session, a message about copyright shows up in the session timeline. Claude Desktop introduced this behavior on 2026-07-07 with version 1.19367.0, and the message is called the copyright-access notice.